With tool search enabled in Claude Code, some tools are deferred, so Claude has to find and load them. A built-in tool covers both steps, running the search and loading the deferred tools. Its name is `ToolSearch`, written as one word, and that exact string is what identifies it in permission rules, hook matchers, and subagent tool lists.